**How to handle bodies, waits and variadic arguments in the Anthropic SDK for Go**

The anthropics/anthropic-sdk-go repository has its own rules for hand-written code in `REVIEW.md`. Following these steps avoids several findings that the file tells reviewers to report as Important.

**Step 1: Replace a request body completely.** Middleware that swaps `req.Body` must also set `GetBody` and `ContentLength`. Later middleware and `net/http` can't resend the body on a retry or redirect without `GetBody`, and `net/http` fails the request when `ContentLength` is stale.

**Step 2: Restore a response body.** Middleware that reads a whole `res.Body` up front must close it and put back a readable copy.

**Step 3: Wait with a timer.** In non-test code, `time.Sleep` is flagged. Use a timer in a `select` that also has `case <-ctx.Done()`.

**Step 4: Guard channel sends.** A send outside a `select` is flagged in non-test code as well. Put it in a `select` with `ctx.Done()`, as here, where `ch` and `v` stand for any channel and value:

```go
select {
case ch <- v:
case <-ctx.Done():
}
```

**Step 5: Use the context the function was given.** Inside a function that has a `ctx`, calls to `context.Background()` or `context.TODO()` are reported. For work that must outlive cancellation, use `context.WithoutCancel(ctx)`.

**Step 6: Leave variadic parameters alone.** Calling `append` on a variadic parameter can write into the caller's slice. Build the combined list with `slices.Concat` or in a new slice.